**27+ tools, with Claude making the API calls**

More than two dozen PostHog tools, given as "27+" in a Claude plugin marketplace listing, can be driven from Claude Code by plain-language requests. They span five kinds of work: insight queries, feature flag management, A/B experiments, error tracking and analysis of LLM (large language model) costs. Per that listing, the API calls are handled by Claude rather than written by the user. This toolset comes with the PostHog plugin.